It is the 3rd, wages are due on the 15th, and Omar, who runs a small electrical contracting firm, is adding up expected payments on the back of an envelope to see whether the money will be there. The /plan-payroll skill in the Claude for Small Business plugin answers that question with a forecast.

Claude reads his bank balance, open invoices, bills due and incoming settlements, then builds a 30-day cash view. The chart marks the low point and the payroll dates, giving a clear read on whether payroll is covered. Omar starts it with a prompt such as "Get me ready for payroll on the 15th," naming QuickBooks for cash and PayPal for settlements. He then reviews the forecast and chooses the next move himself: chase the overdue invoices, or skip ahead to the next payroll.